The MCP connector is the tool integration through which an agent built on Claude in Microsoft Foundry, hosted on Azure, calls an external tool. According to the on-demand webinar "Claude in Microsoft Foundry: Tool Integrations in Practice," the connector's scoping controls what data leaves a user's Azure environment. That session explains how the scoping does so. It also goes through the setup checks that get all five of its tools running correctly the first time: tool search, the MCP connector, web search, web fetch, and structured outputs.